**Pacing a cleanup of thousands of stored files**

Deleting 5,000 old files one at a time with `DELETE /v1/files/{file_id}` takes about ten minutes at the fastest pace the Claude API allows, which is roughly 500 file-related requests each minute. Spread the calls out, or write to sales@anthropic.com to ask for a higher ceiling. The constraint behind this is the Files API rate limit.